Claude Opus 5 at low effort, paired with a Claude Fable 5.1 advisor (a stronger model it could consult) on Claude Managed Agents, ran Chartography, Surge AI's chart-reading benchmark, twice on August 30, 2026. It scored 63.0 and 67.0, a mean of 65.0, at $0.47 USD a chart, and it consulted the advisor on 88% of tasks. Fable 5.1 alone at `medium` effort scored 67.5, equal within run-to-run noise, and the pairing cost about 1.8 times as much per task. A consult that fires on most tasks costs more than running the stronger model itself.